Five separate angles are applied to the changes in a pull request: whether they comply with CLAUDE.md, whether they contain bugs, what context the git history provides, what was said in previous pull request comments, and whether the code comments hold up under verification. One independent reviewer agent handles each angle. These five reviewers make up the automated review in Code Review, a plugin in the Claude marketplace on claude.com.